**Q: Our availability tool calls three services and applies substitution rules itself. It works, but it keeps growing. Is that a design smell?**

Yes, by the standard of Anthropic's September 2026 commerce agents guide, which warns against stitching missing backend logic together at the tool boundary. Its example is an availability check that calls the catalog, the inventory service per store and the fulfillment service, then applies substitution rules and pickup eligibility in the tool's own code. Such a tool is overloaded with domain knowledge and hard to keep correct as rules change.

The fix is one backend endpoint that answers the question, called by an agent tool. Some tools do genuinely fan out: a merchant agent's "get today's snapshot" query reads sales, inventory and campaign status in three independent calls.